A site reliability engineer, Anika, reports each week on how many outside hosts new Anthropic-hosted environments may reach. Her script turns missing numbers into zero, so some environments appear to be permitted no hosts at all, which surprises their owners.

The number comes from `num_allowed_hosts` in the `anthropic_cloud` config of environment activities, such as `environment_created`, in the Compliance API feed (`GET /v1/compliance/activities`). It gives the number of hosts on the environment's allowlist. The field is optional and is unset when the networking mode carries no allowlist, which is different from an allowlist with zero entries.

Anika changes her Python to keep the two cases apart and prints `networking_type`, the networking mode, alongside:

```python
hosts = config.get("num_allowed_hosts")
label = "no allowlist" if hosts is None else f"{hosts} hosts"
print(config["networking_type"], label)
```